Microsoft Foundry (hosted on Azure) omits ten models from its threshold compaction list that appear for Microsoft Foundry (hosted on Anthropic) and Claude Models on Google Cloud (Google managed). They are Claude Fable 5.2, Claude Fable 5.1, Claude Fable 5, Claude Mythos 5.2, Claude Mythos 5.1, Claude Mythos 5, Claude Opus 5.6, Claude Opus 4.7, Claude Opus 4.6 and Claude Sonnet 4.6. Threshold compaction is the Messages API beta that summarizes older context when input tokens reach a trigger.